Coaches at a rowing club's training portal tap "build my week" and watch the plan crawl out line by line. The portal reaches Claude through Microsoft Foundry (hosted on Azure), and its developer is hunting for a request parameter that makes output faster.

On this platform the lever is the deployment. Fast mode, which produces up to 2.5x higher output tokens per second from the same model at premium pricing, is available on Microsoft Foundry (hosted on Azure) through the Messages API for Claude Opus 5.5 only.

Foundry gives fast mode its own model IDs, which end in `-fast`. The developer sends requests to a deployment of the Claude Opus 5.5 fast mode model and leaves `speed` out, since the deployment sets the speed. To fall back to standard speed after a rate limit error, the portal retries on a deployment of the standard model.